**Q: Which keys go in the dict for a memory store when I create a Claude Managed Agents session in Python? Do I reference the store by its name?**

Reference it by ID, not by name. Each entry in `resources` carries `"type": "memory_store"` and a `memory_store_id`, the `memstore_...` value returned when the store was created. Two keys are optional: `access` (`read_write` by default, or `read_only`) and `instructions` (guidance for this session).

```python
session = client.beta.sessions.create(
    agent=agent.id,
    environment_id=environment.id,
    resources=[
        {
            "type": "memory_store",
            "memory_store_id": store.id,
            "access": "read_only",
        }
    ],
)
```

Memory stores are in beta. If you set beta headers yourself, remember that this is a session endpoint, so it uses `managed-agents-2026-04-01`.